A product counsel is about to message an engineering lead about a policy gap. The draft names a regulation, cites it and gives a due date, and she wants to know whether those details have been checked before they land in his inbox.

Under the gap-surfacer skill in the regulatory-legal plugin of Anthropic's claude-for-legal repository, they have not been, and Claude is told to say so. When a Slack message contains any citations, deadlines or compliance conclusions, the skill instructs Claude to add this to the send preview: "⚠️ The citations in this message are unverified — I'm not confirming they're current before sending. Do you want me to add a 'verify before acting' line?" She can accept the extra line for the engineering lead. Either way, the message goes out only after her explicit yes.